`max` is the value of the Claude API effort parameter to use when correctness matters more than cost. Effort governs the trade-off between thoroughness and token efficiency on models that support it, and a request sets it inside `output_config`:

```
output_config: {effort: "max"}
```

By comparison, `medium` is often a favorable balance between the two concerns.